A developer named Hana is reviewing how Claude filled a vendor registration PDF that had no fillable fields, and she wants to see where the answers and their positions are written down.

FORMS.md of the pdf skill in the anthropics/skills repository puts them in `fields.json`. Its `pages` list gives each `page_number` and the page dimensions. Each entry in its `form_fields` list holds `page_number`, `description`, `field_label`, `label_bounding_box`, `entry_bounding_box` and `entry_text`. In the sample entries, a text field's `entry_text` has `text` and `font_size`, while a checkbox is marked with `{"text": "X"}`.

```json
{
  "pages": [
    {"page_number": 1, "pdf_width": 612, "pdf_height": 792}
  ],
  "form_fields": [
    {
      "page_number": 1,
      "description": "Last name entry field",
      "field_label": "Last Name",
      "label_bounding_box": [43, 63, 87, 73],
      "entry_bounding_box": [92, 63, 260, 79],
      "entry_text": {"text": "Smith", "font_size": 10}
    },
    {
      "page_number": 1,
      "description": "US Citizen Yes checkbox",
      "field_label": "Yes",
      "label_bounding_box": [260, 200, 280, 210],
      "entry_bounding_box": [285, 197, 292, 205],
      "entry_text": {"text": "X"}
    }
  ]
}
```